**How the model asks to leave the sandbox in the TypeScript Agent SDK**

A sandboxed agent can ask to run a single command outside the sandbox, where that command gets full system access. This is available while the `sandbox` option has `allowUnsandboxedCommands` enabled (its default is `true`), and Claude Code puts the request through permission evaluation. Because of the access involved, your `canUseTool` handler, which returns an allow or deny decision, needs to check these calls with care, bearing in mind that not all of them reach it. The handler recognizes one by a flag that the model places in the tool input, `dangerouslyDisableSandbox: true`.

```typescript
if (tool === "Bash" && input.dangerouslyDisableSandbox) {
  console.log(`Unsandboxed command requested: ${input.command}`);
}
```